A developer used to the Claude Platform APIs expects client SDK support, Claude Platform usage billing, paths under `/v1/...`, and stable or standard beta status. Triggering a Claude Code routine (a saved prompt, repositories, and connectors) over HTTP works differently on each count: no SDK supports the call, the run counts as Claude Code subscription usage on claude.ai, the URL sits under `/v1/claude_code/...`, and the stability level is experimental. These traits describe the routine fire endpoint, part of the Claude Code product surface.